**Decision guide: does Unified Claude's CMEK support apply to your organization?**

The Claude changelog announced that Unified Claude works with customer-managed encryption keys, known as CMEK, which are an organization's own encryption keys. Three questions, taken in order, show what that announcement means for a particular organization.

1. **Is the organization eligible?** The announcement was written for eligible organizations. An organization that is not eligible falls outside the group that the changelog entry addresses.

2. **Has the organization set up CMEK?** Eligibility is only one of the two conditions. The entry is for eligible organizations that have also set up customer-managed encryption keys, so an eligible organization with no CMEK setup does not match the description. When both answers are yes, the announcement applies: Unified Claude works with that organization's own keys.

3. **Is a feature that the organization uses affected?** Under CMEK, certain features are switched off and others work differently. The page to consult is "What CMEK covers on Claude Enterprise," which holds the list of features that are off or changed.

As an example, consider an administrator at an eligible organization where CMEK is already set up. The first two questions are settled, so Unified Claude works with the organization's keys. To learn whether a particular feature is off or changed, the administrator looks for it in "What CMEK covers on Claude Enterprise."